An M&A associate is designing three columns for a contract grid: the exact wording of a defined term, the kind of consent an assignment clause requires, and a note that fits no neat format. The `tabular-review` skill in the `corporate-legal` plugin (Anthropic's `anthropics/claude-for-legal` repository) offers a column type, or fixed answer format, for each.

`verbatim` returns an exact character-for-character quote, intended for defined terms, operative clause language, and anywhere the words matter. `classify` returns a single value from a fixed list the user defines, such as yes/no, present/absent, or clause variants like "sole consent" / "consent not unreasonably withheld" / "silent". `free` returns a short free-text summary. The skill says to use `free` sparingly and only when the other types genuinely don't fit, because it is the type that drifts.